`testOAuthFlow()` is the example function that the Zoom plugin's Marketplace Publishing & ISV Guide (in Anthropic's knowledge-work-plugins repository) uses to test a Zoom app's OAuth flow before Marketplace submission. It has five steps: generate the auth URL, complete OAuth manually in a browser, verify token storage, test API calls, and test webhook handling. `ZoomAPIClient` is the guide's class for calling the Zoom API on behalf of one customer account.

```javascript
async function testOAuthFlow() {
  // 1. Generate auth URL
  const authUrl = generateAuthUrl();
  console.log('Auth URL:', authUrl);
  
  // 2. Complete OAuth manually in browser
  // 3. Verify token storage
  
  // 4. Test API calls
  const client = new ZoomAPIClient(testAccountId);
  const users = await client.getUsers();
  console.log('Users:', users);
  
  // 5. Test webhook handling
  await simulateWebhook('meeting.started', testPayload);
}
```